**Finding out who changed a federation issuer, and when**

Questions about who created, last updated or archived an OIDC issuer registered for workload identity federation on the Claude API are answered by tagged actor IDs that begin with `user_` or `svac_`, though any of them can be null. They appear in `created_by_actor_id`, `updated_by_actor_id` and `archived_by_actor_id` respectively. The times of creation and of the most recent update are stored in `created_at` and `updated_at`. All five fields belong to the `FederationIssuer` object.